Asked about the key contributors to sales changes, an extraction may find that the document offers numbers but no management explanation. Apple's Q2 FY2023 PDF held a balance sheet, an income statement and a cash flow statement, without a Management's Discussion and Analysis (MD&A) section. The model reading it marked management's qualitative factors as "not available in this document" and then reasoned from the data, calling Mac's 31.3% quarterly decline the largest driver of the overall drop. That model was a Claude Haiku 5.5 sub-agent in the sample run of the Claude Cookbook's "Using Haiku as a sub-agent" (March 13, 2024).